The last chance to retrieve or erase a linked workspace's contents comes partway through deleting an Enterprise Frontier Safeguards (EFS) customer's user profile on Claude Platform. At that point the platform saves any files and message batch results it needs and removes any it must erase. The next step leaves the remaining contents in existence but out of reach, with no download, no deletion and no undo. That step is archiving the workspace.